Two colleagues in an insurance company's operations team disagree. One says that the new AI system they are planning is just their old scripted automation with a fresh label. The other thinks it is a different kind of thing but cannot say where the line falls.

The Anthropic and Mesh-AI webinar "Building with Claude in Europe: Agent Fundamentals" lists this question among its topics. According to its description, viewers learn the difference between workflows and agents, the philosophical foundations of "agency", and what makes truly agentic systems distinct from traditional automation. The comparison with traditional automation matches the first colleague's objection, and the comparison of workflows with agents addresses the line that the second colleague wants to draw. The webinar is available on demand, so both can watch it and then return to their argument.